Kofi's prototype MCP server is a minimal script that can handle only one HTTP request at a time. He wants to try its tools in the MCP Inspector, but a legacy connection brings a second request into play before he calls anything.

On a legacy Streamable HTTP connection (MCP before the 2026-07-28 revision), the Inspector opens a standalone `GET` notification stream after `initialize` for notifications that belong to no request. The fix is the **Suppress Notification Stream** option, found in **Server Settings**. With it turned on, the Inspector skips that stream, which lets him inspect a server that cannot serve a second concurrent request.

The option is legacy-only. Modern (2026-07-28) connections never open the stream in the first place, so if Kofi later moves the script to the modern era, the setting does not apply.